Creating, listing or archiving a service account for an Anthropic organization starts with the right credential: an OAuth bearer token with the `org:admin` scope, because API keys are rejected for this part of the Claude Admin API. With the token in place, run `ant beta:organization:service-accounts` with `create`, `list` or `archive`. Python offers the same three methods on `client.beta.organization.service_accounts`, backed by `/v1/organizations/service_accounts`.